A policy check on Claude Code's `plugin.register` event, sent when a mod is about to load, can throw after it has already passed the event on with `next`. For a user's mod, the fail-closed `.catch` handler doesn't call `next` again in that case. It falls back to a refusal that carries a reason:

```javascript
return { refuse: 'Acme policy check failed, so this mod was not loaded' }
```

From v2.1.326, that refusal excludes the entire plugin and not only its hooks module. The handler recognizes the situation through `next.called`, which it tests with `!next.called` on the line before the refusal.